**Q: I'm new to support work and keep mixing up bugs, how-to questions and feature requests. How does the ticket-triage skill in Anthropic's customer-support plugin tell them apart?**

The skill's category taxonomy defines each one and lists signal words, the phrases that hint at a category. Bug means the product is behaving incorrectly or unexpectedly, and its signals include error, broken, crash and not working. How-to means the customer needs guidance on using the product, shown by wording such as "how do I", "where is" or configure. Feature request means the customer wants a capability that doesn't exist, often phrased as "would be great if", "wish I could" or "any plans to".